**The beekeeping log that changed only its model name**

Hobby beekeepers dictate hive inspections into an app that files them through tool calls. The app ran on Claude Sonnet 5.5 with up-front reasoning switched off. After the developer moved it to Claude Sonnet 5.6 and left the other request fields alone, every call failed with a 400 `invalid_request_error` that begins:

```text
"thinking.type.between_tools" is not supported for this model.
```

The cause is this leftover field:

```json
{"thinking": {"type": "between_tools"}}
```

The Claude API accepts the `between_tools` thinking type on Claude Sonnet 5.5 only. Every other model rejects it, and Claude Sonnet 5.6 is no exception. She can clear the error in two ways: delete the `thinking` field from the request (it is named `Thinking` in the C# and Go SDKs), or replace `between_tools` with a value that the new model accepts.